**Questions and answers about running agents in parallel in Claude Code**

**How many approaches are there?**
There are five: subagents, agent view (research preview), agent teams (experimental, disabled by default), dynamic workflows, and projects. They vary in how closely you steer the work and in whether it runs on your machine or in the cloud.

**Are worktrees one of the five?**
No. A worktree gives a session its own git checkout so that parallel sessions each edit a separate copy of the files, which isolates tasks that touch the same files. Use worktrees for sessions you run yourself. Subagents can each get one, and a session dispatched from agent view moves into one before editing files.

**Can one of my sessions tell another what it found?**
Yes. With cross-session messaging, Claude lists and messages your other Claude Code sessions locally, on another machine, or in the cloud. It works between sessions you run yourself, including those dispatched from agent view. Like worktrees, it is a supporting tool that runs no agents itself.

**What is a thread?**
Threads are the parallel sessions Claude starts in a project, which is one ongoing conversation at claude.ai/code or in the desktop app. Each thread receives the project's instructions and runs in the cloud, or on your computer through Remote Control when you ask. Claude shows which threads need you. Projects are in public beta on Pro, Max, Ultra, Team, and Enterprise.

**Should I type `/subtask` or `/fork`?**
`/subtask` starts a forked subagent, which inherits your full conversation context; Claude also spawns these itself where fork mode is on. `/fork` copies the whole session into a new background session running alongside it. If agent view is turned off, `/subtask` isn't available and `/fork` starts the forked subagent.